**Which extension goes on which MCP tunnel certificate**

Six extensions are divided evenly between the two certificates generated by hand for a Claude Platform MCP tunnel (research preview). The server certificate takes a Subject Alternative Name of `DNS:${TUNNEL_DOMAIN},DNS:*.${TUNNEL_DOMAIN}`, plus `authorityKeyIdentifier = keyid,issuer` and `extendedKeyUsage = serverAuth`, all kept in `data/tls.ext`. The CA takes `basicConstraints=critical,CA:TRUE`, `keyUsage=critical,keyCertSign,cRLSign` and `subjectKeyIdentifier=hash`. So that the CA meets the certificate requirements whatever a distro's `openssl.cnf` says, those three are passed on the `openssl` command line with `-addext`.